**`CrashLoopBackOff` on a self-hosted Agent Proxy pod**

`CrashLoopBackOff` is one of two signs of trouble during a Kubernetes rollout of Claude Code's self-hosted Agent Proxy. The other is a rollout that keeps waiting and doesn't reach the success message of `kubectl rollout status`. Both call for the same response: read the log of the affected pod to find the reason. A refused Agent Proxy key is one example of a reason that the log can show.